**Giving Claude Opus 5 a tool and visible reasoning in one Python request**

To have Claude Opus 5 reason about a question and also look up data, a Python developer first describes the tool as a dictionary with a `name`, a `description` and an `input_schema`. The request then names the model, asks for summarized reasoning, sets effort inside `output_config`, and lists the tool. All of it goes into `client.messages.create` on a client made with `anthropic.Anthropic()`.

```python
import anthropic

weather_tool = {
    "name": "get_weather",
    "description": "Get the current weather for a city.",
    "input_schema": {
        "type": "object",
        "properties": {
            "city": {"type": "string", "description": "City name"}
        },
        "required": ["city"],
    },
}

client = anthropic.Anthropic()

response = client.messages.create(
    model="claude-opus-5",
    max_tokens=16000,
    thinking={"type": "adaptive", "display": "summarized"},
    output_config={"effort": "high"},
    tools=[weather_tool],
    messages=[{"role": "user", "content": "Plan a two-stop road trip, weighing weather and drive time."}],
)
```